A purchasing manager and a quality manager are both dealing with the same bad batch from a vendor, and each wants only the part that concerns their own work. Chain 5, one of the numbered workflows in the Claude for Manufacturing plugin, produces two command-center pages from one run. The Quality page takes the corrective action record, and the Supply Chain page takes the supplier signal. The plugin's file `command-center.md` specifies that these are separate artifacts with separate audiences, not one page with two sections. The quality manager therefore reads the Quality page while the purchasing manager reads the Supply Chain page. Each of the two must end with its own line stating whether it was published as a dashboard or offered for the user to place.